**Tracer provider registration: a step with a deadline (Anthropic Ruby SDK)**

Registering the tracer provider is the setup step that prepares OpenTelemetry to handle spans, and in Ruby it happens through `OpenTelemetry::SDK.configure`. For the Anthropic Ruby SDK the step has a deadline: it has to be done before the first call that should be traced. In a script, that puts the configuration block above the first Claude API call of interest.

```ruby
OpenTelemetry::SDK.configure do |config|
  # config.add_span_processor(...)
end

client = Anthropic::Client.new
# calls that should be traced come after this point
```